After a semester of group work, a university lab coordinator has dozens of loose Zoom whiteboards. She wants a script that files each one under the right research project and can take a board back out if it was filed wrongly.

Both actions have their own OAuth scopes, the permission strings that Zoom attaches to API endpoints. According to the granular OAuth scopes reference (`granular-scopes.md`) in the partner-built Zoom plugin of Anthropic's knowledge-work-plugins repository, "Move whiteboards to a project" uses `whiteboard:write:project_whiteboard`, and "Remove whiteboards from a project" uses `whiteboard:delete:project_whiteboard`. Each comes with an `:admin` variant too: `whiteboard:write:project_whiteboard:admin` and `whiteboard:delete:project_whiteboard:admin`. These use the resource name `project_whiteboard`, which differs from the `project` scopes listed for creating or deleting the project itself, so her script asks for the write and delete forms of `project_whiteboard`.